**Session security settings in Claude Enterprise**

Session security settings are a Claude Enterprise identity and access management control that administrators configure for their organization. They cover three areas: session timeout, re-authentication, and session management policies. They are separate from the network-related controls, IP allowlisting and Tenant Restrictions, which govern approved IP ranges and access to unauthorized Claude organizations.